**`AnthropicOkHttpClient.builder().timeout(...)` replaces the 10-minute default**

`timeout(...)` on the client builder takes a `java.time.Duration` and makes it the default for all method calls of that client. Left unset, the Anthropic Java SDK lets a non-streaming Claude API request run for 10 minutes before it times out. A whole-request value like the 30 seconds below also ends any stream that runs longer than that.

```java
import com.anthropic.client.AnthropicClient;
import com.anthropic.client.okhttp.AnthropicOkHttpClient;
import java.time.Duration;

AnthropicClient client = AnthropicOkHttpClient.builder()
    .fromEnv()
    .timeout(Duration.ofSeconds(30))
    .build();
```